**Q: If I connect a new service while I'm on a channel's page in the Claude Tag admin settings, won't that credential become usable all over our Slack?**

It won't. A credential connected from a channel's page or a workspace's page is added only to that place. A credential connected from the **Slack** page, which covers every connected workspace and channel, does apply everywhere.

To connect one, open the page from the **Channels** tab at `claude.ai/admin-settings/claude-tag`, select **Add** under **Claude's access**, and choose **Connector**. The dialog's **Connectors** tab first lists the connectors already on the **Claude's connectors** tab of **Claude's access**. Below them, **Connect new** shows the services you can connect for that place.